**Events where a failed hook never blocks through `onFailure`**

An action can proceed after its hook callback fails even though the matcher asks for a block. In the Claude Agent SDK, the request is `onFailure: "block"` in TypeScript (from v0.3.317) or `on_failure="block"` in Python (from v0.2.177), and some events disregard it entirely. Don't count on the setting to hold anything back for the four that do: `TeammateIdle`, `TaskCompleted`, `SubagentStop` and `Stop`.